A person who wants to approve every email, Teams message, calendar change or response, and automatic reply that Claude makes through the Microsoft 365 connector should not rely on the automated risk check, because it can miss risky actions. Using Manual keeps the approval with the person, and so does setting the tool's permission to "Always ask" where that option is offered. Without one of these, Claude can carry out such actions unprompted unless the check flags them or the organization requires approval, which is how "Automatically approve" mode works.